The MagicSchool Connector's listing on the Claude marketplace (MagicSchool AI) pairs each of three uses with an example prompt. For saving teaching content, the prompt is "Save this lesson plan to my MagicSchool Resource Library." For creating reusable classroom resources, it is "Turn this activity into a MagicSchool resource I can edit and use later." For importing planning materials, it is "Save these unit planning notes to MagicSchool so I can reuse them with my class."